**My Claude API agent has dozens of tools, but a typical request needs two or three. Do I really have to put every schema in the prompt?**

No. The Claude API has a feature called tool search for exactly this situation: a large tool set where only a few tools matter for any given request. Claude searches the available tools and loads just the schemas relevant to the task. The remaining definitions stay out of the context window, so you avoid carrying all of them upfront. Tool search is the right choice when two things are true: you have many tools, and each request uses only a small share of them.